Following a teammate's notes on getting phone messages into Claude Code, Hannah ran `claude --help` to confirm the launch flag. It wasn't listed, and she concluded that the notes were outdated or her install was broken.

The notes describe Claude Code channels, MCP servers that push events into a running session. Channels are a research preview feature, and while the preview lasts neither `--channels` nor `--dangerously-load-development-channels` appears in `claude --help`. Both flags work anyway, so with the iMessage plugin installed on her Mac she can run:

```bash
claude --channels plugin:imessage@claude-plugins-official
```

Preview status carries a second consequence. The `--channels` flag syntax and the protocol contract may change based on feedback, so a launch script or custom channel that Hannah writes now may need updating later. Issues and feedback go to the Claude Code GitHub repository.